**`stop_reason` versus `stop_details` on the idle event: same thing twice? (Rust, Claude Managed Agents)**

They are separate fields of the `SessionStatusIdle` event in the Managed Agents beta. `stop_reason` is read with `idle.stop_reason.kind()`, and it tells your loop whether to finish: break on anything except `"requires_action"`. `stop_details` is optional, and when it is present its `kind()` names why the session stopped early, such as a refusal. Inspect `stop_details` first, since code placed after the `break` never runs and the cause would go unlogged. Here `Event` is an alias for `BetaManagedAgentsStreamSessionEvents`:

```rust
Event::SessionStatusIdle(idle) => {
    if let Some(details) = &idle.stop_details {
        eprintln!("Stopped early: {}", details.kind());
    }
    if idle.stop_reason.kind() != "requires_action" {
        println!("Stopped: {}", idle.stop_reason.kind());
        break;
    }
}
```